One spreadsheet column titled "API limit" is all that a wedding-planning startup keeps for its Claude API usage, and the founders argue over whether it should hold dollars or calls. They also want their experimental seating-chart project kept on a shorter leash than the live guest-messaging feature.

The column should be two. A spend limit sets the maximum monthly cost an organization can incur for API usage. A rate limit sets the maximum number of API requests an organization can make over a defined period of time.

Ownership differs as well. The Claude API enforces service-configured limits at the organization level, so they cover the startup as a whole. An organization can also set user-configurable limits for its workspaces, which means the founders can place the seating-chart experiment in its own workspace and give that workspace a limit they choose.